**Is there a ready-made walkthrough for using Claude when we're about to extend an offer to a finalist?**

Yes. Claude Academy has a use case called "Offer process," aimed at HR teams and built on Claude Cowork. It is listed as a 10-minute workflow. By the end you have an offer package for your finalist made of three pieces: an email to the candidate, the offer fields filled in, and an HTML deck that is ready to screenshare on the offer call. The walkthrough covers setting up a folder and tools, the prompt that produces the package, turning the work into a reusable skill, running that skill on a schedule, and sharing it with teammates.